An elementary teacher in Texas wants her leveled materials labeled with the standards her school uses, not national stand-ins. She is unsure how to make that happen.

The `k12-lesson-differentiation` skill in Claude for Teachers tells Claude to look for the teacher's state before any call to the Learning Commons Knowledge Graph, a connector to academic standards. Claude scans the conversation and any uploaded lesson for three signals:

- statements such as "I teach in [state]"
- state-specific standard code formats (TEKS, SOL, OAS/PASS, MA, CA/HSS or CA/CCSS)
- a lesson URL on a state agency domain, such as tea.texas.gov

Writing "I teach in Texas" supplies the first signal. When a state is found, it is passed in every `find_standard_statement` call in Step 2 as:

```
jurisdiction="<state>"
```

All output then uses state framework codes rather than national proxies.